**Ankra AI and the Ankra plugin**

Ankra AI is a model service run by Ankra AB through OpenRouter and Groq. According to the Claude marketplace listing for the Ankra plugin, which builds, ships and operates Kubernetes with Ankra, some of the plugin's tools pass work to this service. The listing says "some" tools rather than all of them, and it points to the plugin's README for the statement of which tools do so.